**How do I let staff move their Claude Desktop data to a new laptop?**

*We're replacing a batch of computers, and people want to bring their Claude Desktop data along. I'm an admin on Claude for Government. Where's the switch?*

It's called **Export and import between computers**. In the admin portal, go to **Settings > Config > Product availability**, expand that setting, turn on its switch, and click **Save changes**. Members can then export their Claude Desktop data to a zip file and import it on another computer.

Keep three things in mind. The setting is off by default, so nobody can do this until you enable it. It requires Claude Desktop 6.6395.0 or later, and earlier versions ignore it. The exported zip file also isn't encrypted.